**Code review: MCP policy for Claude Code managed settings**

The change under review adds an MCP allowlist and denylist to the managed settings file:

```json
{
  "allowedMcpServers": [
    { "serverName": "internal-tool" },
    { "serverUrl": "https://mcp.sentry.dev/*" },
    { "serverCommand": ["python", "/usr/local/bin/approved-server.py"] }
  ],
  "deniedMcpServers": [
    { "serverName": "dangerous-server" },
    { "serverUrl": "https://*.untrusted.example.com/*" }
  ]
}
```

**The `serverUrl` allow entry: approved.** Note its side effect. As soon as the allowlist holds a single `serverUrl` entry, Claude Code requires each remote server (HTTP or SSE) to match a URL pattern, and names stop counting for remote servers. A user can't slip in an unlisted endpoint by labeling it with an allowed name.

**The `serverCommand` allow entry: approved.** It has the same effect on stdio servers, the local ones started by a command. Each must now match a listed command exactly, and a `serverName` match would count only if the list had no command entries.

**The `internal-tool` name entry: please remove or replace.** Remote and stdio servers both have a stricter entry type in this list, so a `serverName` allow entry can never match anything. If `internal-tool` should run, list its URL when it is remote, or its full command array when it is local.

**The denylist: approved.** Pairing the two lists in one policy is supported. The name entry does work here: since it sits in managed settings, Claude Code blocks a server called `dangerous-server` on its name alone. The wildcard entry covers subdomains of `untrusted.example.com` over `https`.

With the dead name entry deleted, the policy behaves exactly as it does now and is easier to read.